**Two hackathon teams, two ways to reach a tool server**

At a music-tech hackathon, one team wants Claude to call tools on a remote MCP server that searches a song catalog. Another team has an MCP server running locally on a laptop next to their synthesizer, and they also want its prompts and resources.

The choice on Claude Platform depends on who runs the MCP client, the program that talks to the MCP server.

The first team uses the MCP connector. It connects Claude to remote MCP servers so that Claude can call their tools, and the team runs no MCP client of its own.

The second team runs its own MCP client and uses the client-side MCP helpers. These SDK helpers convert between MCP types and Claude API types, and they are meant for cases such as local servers, prompts or resources.